**Where groups with source type `"direct"` come from**

In a Claude Enterprise tenant, `"direct"` is the source type given to RBAC (role-based access control) Groups that are created via the API. Adding such a group to the tenant takes a single `POST` request to the `rbac_groups` path among the Claude API's beta Organization endpoints. Anthropic's reference calls that operation Create RBAC Group.

```
POST /v1/organizations/rbac_groups
```